A journalism nonprofit holds interviews in its own web app and has asked Fatima to add text messages, recording indicators and live captions. To plan the work, she turns to the quick reference table of Zoom Video SDK for Web events in the Zoom plugin for Claude, which has one row for each feature:

- Chat: `chat-on-message`, `chat-privilege-change`, `chat-file-*-progress`
- Recording: `recording-change`, `individual-recording-change`
- Transcription: `caption-message`, `caption-status`, `caption-enable`

The asterisk is shorthand: the reference documents `chat-file-upload-progress` and `chat-file-download-progress` as separate events. `recording-change` fires when the cloud recording state changes, and `caption-message` fires when transcription text is received. Each name goes into a `client.on` call, like this one for captions being enabled or disabled:

```typescript
client.on('caption-enable', (isEnabled: boolean) => {});
```